A biomarker researcher believes that a certain immune cell, visible on routinely stained slides, may track with how long bladder cancer patients live. She wants to test the idea before building a larger study around it. The Owkin connector lets Claude assess the prognostic value of H&E based markers using Pathology Explorer, Owkin's agent for slides from TCGA cohorts. It does so by survival analysis, splitting patients according to features such as specific cell densities or spatial scores. Her question can be asked as plainly as this:

```
Is the density of plasmocytes associated with overall survival in bladder carcinoma?
```

A spatial score could serve as the splitting feature in a follow-up question. Access requires an Owkin platform account, and the integration is for Research Use Only.